Chrome 80, Firefox 75, Safari 14 and Edge 80 are the oldest versions on which a custom browser app can rely for basic video and audio with the Zoom Video SDK for Web. Later versions of each browser are covered as well. These thresholds apply equally to audio and to video, according to the compatibility table in the partner-built Zoom plugin's Video SDK web reference.